**Registering a GitHub OAuth app for Claude Desktop's local connector**

The OAuth app for the local GitHub connector in Claude Desktop on third-party inference is created in the GitHub organization under **Settings → Developer settings → OAuth Apps → New OAuth App**.

1. Give it an **Application name** and **Homepage URL** that users will recognize.
2. Fill **Authorization callback URL** with any valid URL. GitHub requires the field, although the device flow has no redirect.
3. After registering, select **Enable Device Flow** and save; otherwise sign-in fails.
4. Record the **Client ID**.

Don't create a client secret. The device flow has no use for one, and Claude Desktop never requests it.